**Do I need a credential helper in the container for an attached GitHub repo?**

*On my laptop I'd configure Git with a token before pulling. What's the equivalent in a Claude Managed Agents session?*

For a GitHub repository attached to the session, a git proxy handles it. The attached repository is a `github_repository` resource, and it has an `authorization_token`. Operations on that repository, namely `git pull`, `git push` and GitHub REST calls, are routed through the git proxy. The proxy injects the resource's `authorization_token` after the request leaves the sandbox, the same way an Anthropic-side proxy adds vault credentials to MCP tool calls. The agent runs its Git commands while the token is added outside the sandbox.